**I called `client.beta.files.download` and tried handing the result straight to a file write. What's the intended way to save a Claude Managed Agents session file in Ruby?**

Call `.read` on the object that `download` returns, and write that out with `File.binwrite`. The complete sequence with the Anthropic Ruby SDK lists the session's files, picks an ID, downloads and saves:

```ruby
files = client.beta.files.list(scope_id: "sesn_abc123", betas: ["managed-agents-2026-04-01"])
content = client.beta.files.download(files.data[0].id)
File.binwrite("output.txt", content.read)
```

`download` takes a file ID as its argument; here `files.data[0].id` is the first file in the listing. The listing is limited to one session by passing the session ID as `scope_id` along with the `managed-agents-2026-04-01` beta. The name `"output.txt"` is simply the local destination, so choose whatever path suits your program.